A security-relevant setting can be replaced without notice by a value that arrives later or carries higher precedence, and each path allowing this is an interaction site. The resolution order that gets written down includes how sources take precedence over one another, last-write-wins rules, includes, conditional configuration blocks and reload semantics. Recording this order is part of step 1 of the Configuration Interaction Audit, which the Claude Security plugin for Claude Code runs as stage 3 of attack-surface-analysis.